Uploaded skills can disappear from Claude for M365 when Office on Windows opens the add-in on empty storage after an update, so they need a copy elsewhere. In Claude for Government and in third-party platform deployments (Enterprise Admin Console-managed ones included), that copy is manual: hold on to the original file, and for drafted or edited skills copy the text out of **Edit skill**. Where the add-in connects to claude.ai with a Claude account, there is a quicker way. Hovering over an uploaded skill in the **Skills** menu reveals a cloud icon named **Save to claude.ai**.